Missing details are handled in two ways when an operator asks the merchant agent in Anthropic's commerce-agents repository for a discount. A storewide or open-ended request gets a question back, with nothing filled in. A request on named listings gets staged that turn, even without a depth or dates: the gaps are filled with the shallowest discount that meets the goal and the closest window matching the operator's words, and the reply states both plus any concern, thin stock for example. Claude takes these instructions from the pricing-promotions skill.